**What lets Chat in Claude Desktop on 3P dig into a spreadsheet or a PowerPoint file that I attach?**

The feature is called advanced file analysis. Without it, Chat in Claude Desktop on third-party (3P) can read attached files only in the formats that Claude understands natively. With it, Claude can also run code against your attachments and, when the conversation is inside a project, against files in that project's folders.

That makes it useful for spreadsheets, PowerPoint files, and other formats that need parsing, and for inline data analysis on data you attach. The code runs in a local sandbox, never on the host, and both attachments and project folders are read-only there.